Dozens of similar water bottles were on the market before a startup patented the appearance of its own. Its founder now asks whether all those earlier bottles matter when a competitor releases a lookalike.

They do. The infringement-triage skill in Anthropic's ip-legal plugin (claude-for-legal repository) describes the ordinary-observer test for design patent infringement as a comparison test. The hypothetical observer is "familiar with the prior art," meaning the designs that came before. Because the observer knows those earlier designs, the scope of the patented design narrows as the prior-art field crowds. In a crowded field like the founder's, the patent may therefore cover less than he assumes.

The skill tells Claude to flag which prior art is known and which is missing. It does not conclude whether the competitor infringes; the output is a flag list for attorney review.